A back-office manager at a brokerage has two bottlenecks: new-client paperwork piles up unchecked, and the monthly books close late. Two Claude Managed Agent templates in the financial-analysis vertical of Anthropic's anthropics/financial-services repository address them.

`kyc-screener` (KYC means know your customer) parses onboarding documents, runs rules and flags gaps. Its leaf workers, or subagents, are doc-reader, rules-engine and escalator, and only escalator has the `Write` tool.

`month-end-closer` handles accruals, roll-forwards and variance commentary. Its workers are ledger-reader, rollforward and poster, and only poster has `Write`.

Each takes a steering event, the instruction sent to its session:

```
Screen onboarding packet <id>
Close <entity> for period <YYYY-MM>
```

Anthropic states that the repository's agents do not approve onboarding or post to a ledger; every output is staged for human sign-off.